The SIP Phone tag of the Zoom Meetings API contains four operations spread over two paths. On `/sip_phones/phones`, GET lists SIP phones and POST enables a SIP phone. On `/sip_phones/phones/{phoneId}`, PATCH updates one SIP phone and DELETE deletes it. The Zoom plugin for Claude in anthropics/knowledge-work-plugins lists them in its Meetings reference, with `https://api.zoom.us/v2` as the base URL.

```text
GET    /sip_phones/phones            ListSIPPhonePhones
POST   /sip_phones/phones            EnableSIPPhonePhones
PATCH  /sip_phones/phones/{phoneId}  UpdateSIPPhonePhones
DELETE /sip_phones/phones/{phoneId}  deleteSIPPhonePhones
```